**`localhost:8080` as an MCP server name**

`localhost:8080` is a server name that fails with the MCP connector on Claude Opus 5.6, and the colon is the cause. It illustrates a wider change: certain names Claude Opus 5.5 accepts draw a 400 error on the newer model.

```text
localhost:8080    rejected (contains a colon)
```

A name can stay as it is when it's short and uses only ASCII letters, digits, hyphens, and underscores. Try out any name that doesn't fit that description, and give the server a new one if the API refuses it.